**A carefully written `roles` list that has no effect**

You may have listed only your own callers in `roles` for an identity provider that uses one issuer URL for all its customers, and still have no protection from that list. On a self-hosted Claude Managed Agents server, `roles` entries go unread whenever your own authorization service replaces the built-in roles. Turning away token holders from outside your organization is then the job of that authorization service.